Every page fetch failing in Claude Code can come from an organization-level cause. One is a HIPAA configuration, which leaves WebFetch off and appears as `HIPAA` on the `Organization configuration` line. Another is a policy that failed to load, shown on the `Organization policy` line with a mention of web fetch. For that second cause, apply any fix the line gives, and WebFetch returns without restarting after a policy permitting it loads. Both lines are in the output of `/status` in a terminal or VS Code session.